Two products want to let users sign in with Claude, which is in beta. The first is a web service with its own server, and the second is a mobile app that has no server behind it. The web service's server can authenticate the app, so that product registers as a confidential client. The mobile app presents no credential at all and has no client authentication to configure, which makes it a public client. A desktop or CLI app with no server gets the same type.